**Surface differences that sink a correct reply**

A reply from a Claude application can hold the right value and still score zero in an eval. It may arrive inside markdown fences, carry a unit, include a thousands separator, differ in capitalisation or spacing, read `4.0` where `4` was stored, or sit in the middle of a full sentence. Allowing a few equivalent forms of the answer solves this, and so does normalising the output and the expected string before comparing. The fault being corrected is an overly rigid exact-match or substring grader.